A senior advisor wrote a line in his settings months ago allowing saves, started a review this morning with "go ahead," and asked for stress numbers. He is surprised to be asked for permission anyway. The portfolio-rebalance-review skill, part of Anthropic's Claude for Financial Advisors plugin, needs a portfolio saved in the analytics platform before its risk reads can run, and that save stays in his library permanently. The skill lists four things that are not agreement to it: invoking the review, a "go ahead" given before the save request that doesn't mention saving, asking for risk or stress figures before being told they need a save, and a standing instruction in the advisor's settings. His actions all fall on that list, so the skill tells Claude to ask. Agreement means his own words in this conversation about saving in the platform.